**`identity: gcp_access_token` and `identity: gcp_id_token`**

These two values go in an entry of the secrets file of Claude Code's self-hosted Agent Proxy, in place of the entry's `material` field. With either one, the proxy creates a token as its own Google Cloud identity and adds it to sessions' requests to the entry's hosts. The secrets file may contain only one entry of each kind.

```yaml
gcp-id:
  identity: gcp_id_token
  allowed_hosts: [example.com]
```